**If I name a tool in `tool_choice`, do I still have to send its definition, or is the name enough?**

Send both. The definition goes in `tools`, and `tool_choice` points to it by name. This Python request forces `get_weather` on Claude Opus 5, a model that accepts forced tool use:

```python
client = anthropic.Anthropic()

tools = [{
    "name": "get_weather",
    "description": "Get the current weather in a given location",
    "input_schema": {
        "type": "object",
        "properties": {"location": {"type": "string"}},
        "required": ["location"],
    },
}]

response = client.messages.create(
    model="claude-opus-5",
    max_tokens=1024,
    tools=tools,
    tool_choice={"type": "tool", "name": "get_weather"},
    messages=[{"role": "user", "content": "What's the weather like in San Francisco?"}],
)
```

Java and PHP spell the parameter `toolChoice`, while C# and Go use `ToolChoice`. Swapping in Claude Opus 5.6 or 5.5, Sonnet 5.6 or 5.5, Fable 5.2 or 5.1, or Mythos 5.2 or 5.1 produces a 400 error.